**Q: After Claude scores my document summaries for relevance, I thought another ranking pass was mandatory. Is it?**

No, reranking is optional. In Summary Indexed Documents, the document-level Retrieval-Augmented Generation (RAG) approach in the Claude Cookbook guide "Summarization with Claude" (August 7, 2024), reranking comes after relevancy scoring and before the query is answered. Relevancy scoring is where a model ranks each document summary against the query. If you add reranking, it further refines and compresses the top-K results, which are the highest-ranked ones from that scoring. The purpose is to make sure that the most concise and relevant information is presented to the model. If you leave it out, the workflow goes from relevancy scoring straight to answering the query.